The sample classifier hierarchy for Claude ticket routing has three top-level categories, each refined by its own sub-classifier:

- Technical Issues covers intents such as Software Installation, Hardware Troubleshooting and Network Connectivity.
- Billing Questions covers Invoice Clarification, Payment Processing and Refund Requests.
- General Inquiries covers intents such as Product Information, Order Status and Partnership Opportunities.

A top-level classifier makes the broad assignment first, and the matching sub-classifier then narrows it.